**Q: New to OAuth scopes. What do I need to set up for my MCP server, and should I advertise every scope I create?**

On your authorization server, define a scope such as `mcp:tools` and make it available to the Model Context Protocol (MCP) clients that will connect. Some products add a prefix to scope names. If yours does, use the full prefixed name everywhere you would otherwise write `mcp:tools`.

With more than one scope, don't advertise them all. List only the scopes needed for basic use in `scopes_supported`. A client should request everything in that Protected Resource Metadata list when your server's `401` challenge names no scope. When a valid token lacks a scope, your server should return `403 Forbidden` with an `insufficient_scope` challenge so the client can request it.